At a grocery co-op, a volunteer is reviving a price-list bot from late 2024. The code that carried out Claude's file requests was lost, and only a configuration line naming the version `text_editor_20241022` survives. She wants to know what that missing code had to do.

The line identifies the original release of Claude Platform's text editor tool, dated October 22, 2024 and launched with Claude Sonnet 3.5 (now retired). It let Claude view, create and edit files through five commands: `view`, `create`, `str_replace`, `insert` and `undo_edit`. The lost handler would have needed a case for each command it supported.

Her rebuild has one fewer to cover. `undo_edit` was removed in `text_editor_20250429` on April 29, 2025, so the latest version, `text_editor_20250728`, works with `view`, `create`, `str_replace` and `insert`. The tool version should match the model she picks.